**Two submissions for your own product**

An MCP connector and a plugin bundle are the two submissions a developer makes to list their own product in Anthropic's directory. The remote MCP server goes first, as the MCP connector. The plugin bundle follows, carrying skills that teach Claude how to use the server. In the bundle's MCP server configuration, the URL should be the same one used for the connector, so that people who have both see one set of tools rather than two.